# Mid-conversation system messages and the prompt cache

In the Claude Messages API, a mid-conversation system message is a `{"role": "system"}` entry appended to `messages` where a new instruction begins to apply. Supported models include Claude Opus 5.6, Claude Sonnet 5.6 and Claude Haiku 5.5. It is an alternative to editing the top-level `system` field, which alters the start of the prompt and invalidates the cache for everything after it.

The message preserves a cache but never creates one by itself. Caching happens only when the request contains `cache_control`, in one of two forms: the top-level automatic caching field, or an explicit breakpoint on a content block. A request with neither has no savings to protect.

With caching on, the breakpoint goes on the last block that is identical from request to request. That could be the end of the top-level `system` field, the end of the tool definitions, or a stable spot in the message history. The new system message is appended after it. Text that follows the cached prefix leaves the prefix hash untouched, so the cache hit survives.

One turn later, an ordinary mid-conversation system message has become stable history. You can advance the breakpoint beyond it, or let automatic caching do that, and it is read from cache just as other turns are.

That same property makes the message costly to modify. Editing or removing it invalidates the cache from its position onward. On models with preserved thinking, every later thinking block is invalidated too, and the request can fail with a 400 error. An instruction is therefore changed by appending a newer system message. Guidance meant for a single turn should be sent from the outset as a turn-scoped message (`clear_at: "next_user_message"`, in beta with the `mid-conversation-system-clear-at-2026-08-21` header) and then left where it is.